# Recipe: fetch a transcript with the largest tool payloads the server allows

This procedure reads a local session (one that ran on a user's machine) through the Claude Compliance API with tool inputs and tool results cut only at the server maximum.

1. **Set the version header.** Put an available API version in `anthropic-version` on each call. All endpoints refuse an empty or unavailable value and repeat it back, for example `anthropic-version: "2026-10" is not a valid version`. Leaving the header out produces `anthropic-version: header is required` on some endpoints only, the Security posture endpoint among them.

2. **Choose the truncation values.** `tool_use_input_max_bytes` and `tool_result_max_bytes` each accept a positive byte count or `-1`, which selects the server maximum. Zero does not mean "unlimited" and is rejected. The remote session messages endpoint, for sessions that run in the cloud, applies the same rule.

   ```text
   GET /v1/compliance/apps/sessions/local/{session_id}/messages?tool_use_input_max_bytes=-1&tool_result_max_bytes=-1
   ```

3. **Decide on `order` before the first page.** Every `page` cursor from this endpoint is bound to the session and sort order it was issued for. Switching either one midway returns `The page parameter is not a valid cursor for this request.`

4. **Carry `next_page` forward exactly.** Send it as `page` without trimming or editing it. That same invalid-cursor message appears when a token was shortened or changed in storage, came from another endpoint, or was issued under another parent organization. The local session list reacts the same way to such tokens, so a token from the list cannot be used on the messages endpoint.

Each failure in these steps arrives as a 400 with `error.type` set to `invalid_request_error`. Correct the request before resending it.